A hat designer wants one small fix to a photo: the model's glasses should come off. To be safe, he writes a long paragraph describing her hair, her coat, the street and the afternoon light, and the result strays from the photo he supplied.

The QuickDesign skill in the `quickdesign` plugin (anthropics/claude-plugins-community) says that verbose, verbatim re-description fights the reference image in Nano Banana 2. It notes that the same principle applies to the Seedance video model. A prompt should name the change in action, state or setting and leave the unchanged details alone. The skill's example is "Same person, same outfit, same setting — now without the crystal in mouth", which it says works better than re-painting everything. The designer can follow that pattern by stating that person, outfit and setting stay the same and naming only the glasses as the thing to remove.